When a Claude API call from Go starts returning a 400 right after a reasoning setting was added, compare that setting with the model id. A request that switches reasoning off fails on Claude Opus 5.5, Claude Opus 5.6 and Claude Sonnet 5.6 whatever the effort, and on Claude Opus 5 at `xhigh` or `max` effort; in the Anthropic Go SDK that setting is `OfDisabled`. A request that fixes a token budget fails on Sonnet 5+, Opus 4.7+ and Fable / Mythos 5/5.1/5.2; that one is `ThinkingConfigParamOfEnabled`. Both are values for the `Thinking` field.